**Q: I'm new to Claude's Message Batches API. Can someone give me the overall flow in Python, from start to finish?**

There are four steps, because batches run asynchronously and outputs arrive later. First, prepare a list of `Request` objects. Second, submit it with `create`. Third, poll `retrieve` until the status is `"ended"`. Fourth, iterate `results` to gather outputs.

```python
import anthropic
import time
from anthropic.types.message_create_params import MessageCreateParamsNonStreaming
from anthropic.types.messages.batch_create_params import Request

client = anthropic.Anthropic()

# 1. Prepare
requests = [
    Request(
        custom_id="request-1",
        params=MessageCreateParamsNonStreaming(
            model="claude-opus-5-6",
            max_tokens=16000,
            messages=[{"role": "user", "content": "Explain quantum computing basics"}]
        )
    )
]

# 2. Submit
batch = client.messages.batches.create(requests=requests)

# 3. Poll
while True:
    batch = client.messages.batches.retrieve(batch.id)
    if batch.processing_status == "ended":
        break
    time.sleep(10)

# 4. Collect
for result in client.messages.batches.results(batch.id):
    print(result.custom_id, result.result.type)
```

All three SDK calls live under `client.messages.batches`.